**A 400 on a request that shows only three cache markers**

A continue request in a Claude API message thread (beta) carries three breakpoints on its new messages and still fails. The create request had placed one `cache_control` breakpoint on `system` and another on `tools`. Those two keep caching on later turns and are counted each time, which brings the total to 5 against a maximum of 4. Markers on messages the thread stored earlier played no part in the total. The resulting 400 error has the code `thread_unsupported_request`.